**Q: A colleague told me that with Anthropic Sandbox Runtime, locking down only the filesystem or only the network isn't considered enough, and you're meant to do both. Is that accurate?**

Your colleague has it right. The README for Anthropic Sandbox Runtime (`srt`) describes a dual isolation model, which holds that both filesystem and network isolation are required for effective sandboxing. It gives a reason for each half. Without file isolation, a compromised process could exfiltrate SSH keys or other sensitive files. If network isolation is missing, a process could escape the sandbox and gain unrestricted network access.